**Editing exercise: correct four errors in an internal wiki draft**

The draft below describes unblocking the Claude Console of Claude Models on Google Cloud (Anthropic managed). Each numbered sentence is wrong.

> (1) An "Access blocked" page goes away without anyone acting. (2) The administrator must always click **Configure new app**. (3) Under **Scope**, leave the top organizational unit selected to cover only Claude admins. (4) With **Specific Google data**, listing the Claude scope is sufficient.

**Correction 1.** That page, with a code like `admin_policy_enforced` or `access_not_configured`, comes from Google, which treats the Claude Console as a third-party app. It persists until the Google Workspace or Cloud Identity administrator allows the app. It may display that administrator's message or let the person request access.

**Correction 2.** Three paths start from **Security > Access and data control > API controls** in the Google Admin console. **Manage App Access > Configure new app** is for an app that isn't set up. An app already under **Configured apps** gets **Change access**. After an access request, use **Apps pending review > Configure access**. The **Scope** and **Access to Google data** decisions are identical on all three.

**Correction 3.** The top organizational unit covers everyone. To cover the holders of `roles/claude.admin`, click **Select org units**, click **Include organizations**, and check every organizational unit they are in.

**Correction 4.** This option restricts the app to the scopes specified, so each scope the Claude Console requests must be listed:

```text
openid
email
https://www.googleapis.com/auth/claude.api
```

The `email` scope is also written `https://www.googleapis.com/auth/userinfo.email`. The Claude Console requests nothing beyond these three.